An analyst at a logistics firm uses Claude in two very different ways during a week. On Monday he needs a one-line answer; by Thursday he has to hand his manager a finished report backed by a full analysis. He asks whether those jobs will belong in the same place. Anthropic's description of unified Claude, its name for the merging of Chat and Cowork, speaks to exactly that range. Anthropic calls it "one place for everything from asking a quick question to producing a deliverable with a full analysis." The phrase comes from the on-demand webinar "Unified Claude: What it means for admins," which says Chat and Cowork are coming together across web, desktop, and mobile. By Anthropic's account, the analyst's short question and his longer deliverable would both be handled within that one Claude experience.